Asking about a lesson, getting suggestions for what to learn next, turning a passage into a diagram, testing oneself on a passage, and getting feedback on one's understanding are the five things Claude helps with inside Claude Academy. The features are called Ask Claude, Chat with Claude, Visualize, Quiz me, and Knowledge checks, in that order. On Team and Enterprise plans, signed-in users who hold an eligible seat get all five once the organization setting named Claude in Academy is on.